**Citations and input tokens in the Claude API**

Citations, the Claude API feature that ties claims in a response to passages in supplied documents, adds a slight amount to a request's input tokens. The increase has two causes. One is additions to the system prompt. The other is document chunking, the step that divides a document into the smallest units Claude can cite, such as sentences for plain text and PDF documents. The feature is switched on for a document block with `"citations": {"enabled": true}`.